**Verify the release before mirroring it, or after?**

*I'm scripting a mirror of the Claude Enterprise MCP tunnel stack into our own registry. My draft copies first and checks the copies afterward.*

Swap those two. The order for running the tunnel stack from your own registry is:

1. Verify the release at its public addresses, before anything is copied.
2. Copy the release by digest, with a tool that keeps the digest, such as `crane copy`.
3. Point your Helm or Docker Compose deployment at the copies.

If your script uses a tool other than `crane copy`, confirm that it preserves digests. Plan to run the script more than once, since the new images have to be copied before each upgrade.